**Questions and answers about the `commerce-common` package**

These answers concern `commerce-common` (imported as `commerce_common`), the shared package in Anthropic's anthropics/commerce-agents repository.

*How do skills get loaded?*
`SkillRegistry`, found in `skills.py`, loads directories that contain a `SKILL.md` file. Rendering the prompt index is also its job.

*Do the grounding rules apply to every model?*
No. `grounding.py` is for earlier models only. It contains `GroundingRule`, the matchers and `first_forced_tool`.

*Where can I see the list of agent events?*
The docstring of `streaming.py` has it. That module defines `AgentEvent` and also holds `ToolOutcome` and `to_sse`.

*Which file handles presentation?*
That is `presentation.py`, home to `PresentationComponent`, `PresentationExtension` and `run_presentation`. For `ui_partial` frames it offers `enrich_partial`.

*What does `scripts/deploy_managed_agent.sh` use from this package?*
The script runs `manifest.py`, whose purpose is to resolve a Managed Agents manifest.

*Which extras does the package define?*
There are three. `[sdk]` installs the optional dependency of `agent_sdk.py`, and `[mcp]` does the same for `mcp_server.py`. `[examples]` brings in what the example hosts import.

*Are the test tools one of those extras?*
They are handled separately, with their versions pinned in `requirements-dev.txt`.